**Worked example: which events does a reconnecting Go client handle?**

Suppose a Go client rejoins a Claude Managed Agents session through the SDK's beta sessions API. The events below are labeled A to D for discussion only. The client first opens the stream, then builds a set of past IDs:

```go
stream := client.Beta.Sessions.Events.StreamEvents(ctx, session.ID, anthropic.BetaSessionEventStreamParams{})
defer stream.Close()

seenEventIDs := map[string]struct{}{}
history := client.Beta.Sessions.Events.ListAutoPaging(ctx, session.ID, anthropic.BetaSessionEventListParams{})
for history.Next() {
    seenEventIDs[history.Current().ID] = struct{}{}
}
if err := history.Err(); err != nil {
    panic(err)
}
```

Assume the history holds an agent message A, a tool call B and another message C. B has the evaluated permission `ask`, so it is paused until the client allows or denies it, and the history shows no confirmation and no result for it. The set now contains three IDs, but recording B did not answer it. The client still owes B a confirmation.

Next comes the live tail:

```go
for stream.Next() {
    event := stream.Current()
    if _, seen := seenEventIDs[event.ID]; seen {
        continue
    }
    seenEventIDs[event.ID] = struct{}{}
    switch event := event.AsAny().(type) {
    case anthropic.BetaManagedAgentsAgentMessageEvent:
        for _, block := range event.Content {
            fmt.Print(block.Text)
        }
    }
}
if err := stream.Err(); err != nil {
    panic(err)
}
```

If the stream delivers C as well, the lookup finds its ID and `continue` skips it. A later message D is new, so its ID is stored and the `Text` of each block in its `Content` is printed. This excerpt shows deduplication only and leaves out the confirmation and idle branches.